`egress.gateway_enabled` (`CMA_EGRESS__GATEWAY_ENABLED`) switches on egress gateway support in a self-hosted Claude Managed Agents server and defaults to `false`. The gateway is the proxy through which sandboxes reach allowed public hostnames. With the value `true`, the server works with the gateway and accepts vault credentials of type `environment_variable`. The remaining `egress.*` settings depend on it: setting any of them without it stops the server from starting.

```yaml
egress:
  gateway_enabled: true
```